**Q: Suppose a plant manager tells the Claude for Manufacturing plugin, "Schedule the morning report for me." How is it supposed to respond?**

A: Its scheduling document says the honest answer has two parts: explain what the run needs, and explain how the customer can trigger it on their own side. The plugin is a set of skills with no running process, so it cannot schedule anything, and a reply such as "I have scheduled the morning report" would be false. The triggers it can point to are Claude Code's own scheduling where that is available to the customer, an operating-system scheduler invoking Claude headlessly, or a person asking for the report.